**`max_tokens` and `output_config` under their PHP spellings**

`max_tokens` and `output_config` are Claude API request parameters that the Claude PHP SDK exposes as camelCase named arguments of `$client->messages->create()`: `maxTokens:` and `outputConfig:`. The second one holds the structured outputs format, which constrains the reply to a JSON schema. Messages are written differently, as arrays with `'role'` and `'content'` keys. Below, `$schema` is an associative array holding the schema.

```php
$message = $client->messages->create(
    maxTokens: 1024,
    messages: [['role' => 'user', 'content' => '...']],
    model: 'claude-opus-5-6',
    outputConfig: OutputConfig::with(format: JSONOutputFormat::with(schema: $schema)),
);
```